A DevOps administrator launches a fresh process for every agent job. An `ant beta:worker poll --on-work` script claims the job first, so the new process should serve that single job and not go looking for more.

In the Anthropic TypeScript SDK, the beta self-hosted worker has `handleItem()` for a work item that is already claimed. It does what the full worker does for a managed-agents session (sets up the workdir and skills, runs the tools, keeps the item alive), but for that one item. Called with no arguments, it reads `ANTHROPIC_WORK_ID`, `ANTHROPIC_ENVIRONMENT_ID`, `ANTHROPIC_SESSION_ID` and `ANTHROPIC_ENVIRONMENT_KEY`, so inside that command one statement is enough:

```ts
await client.beta.environments.work.worker({ workdir: '/workspace', tools }).handleItem();
```

Here `tools` stands for the tools that he offers the session, and `workdir` is the working directory. The IDs and the key do not appear in the call, because `handleItem()` takes them from those four variables.